A Zoom Team Chat chatbot can acknowledge a webhook before doing any of the work it triggers. The reply goes out first, the payload is handed to a function that is not awaited, and failures from that function are logged through an attached `.catch`:

```javascript
res.status(200).json({ success: true });
processWebhookAsync(req.body).catch(error => {
  console.error('Async processing error:', error);
});
```

In the Zoom plugin for Claude, the Team Chat samples reference lists this among the patterns common to Zoom's samples and names it Async Webhook Processing, with the rule "respond immediately, process async".